**Reading a tool's input from a Claude trace**

To see what input a tool was called with, open its OpenTelemetry tool span from the Claude API or the Anthropic SDK. The tool use's `input` is serialized there as a JSON string, so parse the string before reading the values. Its structure follows OpenTelemetry's `ToolCallArguments` schema. The attribute that stores it is `gen_ai.tool.call.arguments`, one of the span attributes labeled Content.